A Message Batch on the Claude API doesn't fail as a whole when one of its requests is marked to bill a customer through Linked billing. Linked billing (beta) lets a customer's Claude organization pay for usage in your product, but batch requests can't use it. Only the request marked for the customer is refused. The remaining requests in the same batch run as usual.